# Design note: Claude Code deep links in on-call tooling

**Goal.** An engineer who responds to an alert should reach Claude Code in the right repository, with the right prompt, in one click. Claude Code deep links provide this. They are URLs that start with `claude-cli://open` and accept three optional query parameters: `q` for the prompt, and `cwd` or `repo` for the directory. A link with none of them opens an empty prompt in the home directory, so ours will carry a directory and a prompt.

**Placements.**

* An incident runbook step that opens the affected service's repository with a diagnostic prompt.
* A monitoring alert or dashboard that links to an investigation prompt for one metric.
* A CI failure notification that pre-fills the name of the failing job.

Each tool that displays a link must allow custom URL schemes, so we check this per tool before rollout.

**Where sessions run.** Hosting and execution are separate. The link may live on any page, yet the session always opens on the computer where the engineer clicked. Each such computer needs the `claude-cli://` handler, which Claude Code registers once the engineer has sent a prompt in an interactive session there.

**What the engineer sees.** The prompt arrives in the input box unsent. A line underneath warns `Prompt from an external link`, and it disappears only when the prompt is sent or cleared.

**What stays unchanged.** A launched session follows the permission rules and the `CLAUDE.md` of the selected directory, just as a session started any other way would. Claude Code can also ask the engineer to trust the directory before work begins.